A stargazing planner gives Claude the same fixed tools every night, for every user. Its developer considered pasting shortened descriptions to cut repeated processing, at the price of less helpful definitions.

Prompt caching in the Claude API lets the full definitions stay. Add `"cache_control": {"type": "ephemeral"}` to the last object in the `tools` array. That marker is a cache breakpoint, and everything from the first tool through the marked one is cached as the tool-definitions prefix:

```json
{
  "tools": [
    {
      "name": "get_cloud_cover",
      "description": "Get tonight's cloud cover for a location",
      "input_schema": {
        "type": "object",
        "properties": { "location": { "type": "string" } },
        "required": ["location"]
      }
    },
    {
      "name": "get_moon_phase",
      "description": "Get the moon phase for a date",
      "input_schema": {
        "type": "object",
        "properties": { "date": { "type": "string" } },
        "required": ["date"]
      },
      "cache_control": { "type": "ephemeral" }
    }
  ]
}
```

Here the single marker on `get_moon_phase` also covers `get_cloud_cover`. Modifying any definition later invalidates the entire cache: tools, system and messages.